**`is blocked by enterprise policy`**

When Claude Code refuses the git address of a plugin or a marketplace (a catalog that plugins are installed from) with the words `is blocked by enterprise policy`, the refusal comes from your organization's settings. This is a different failure from `Invalid git URL`, which Claude Code reports when its own check of the address finds an unsupported protocol or an address that git could read as naming another server or folder.